By late afternoon, a solo app developer has several finished features, each built by its own Claude Code instance in a Git worktree (a full project copy in a separate directory, on its own branch). Bringing each one into main means repeating the same sequence of directory changes and Git commands.

He can automate it with a custom slash command, created by adding `merge_worktree.md` to `.claude/commands`:

```
Merge the $ARGUMENTS worktree in .trees/$ARGUMENTS.
1. Change into the worktree directory.
2. Examine the latest commit.
3. Change back to the root directory.
4. Merge the worktree branch.
5. Handle any merge conflicts, using commands such as
   "git status" to list them.
```

`$ARGUMENTS` is replaced with the worktree name that he passes to the command. He commits the finished work in a worktree, then runs the command for it.